Priya runs a small candle shop and advertises on Facebook, Instagram and TikTok. She already uses Claude for planning and wishes she could handle her ad accounts there too instead of switching between tools.

Adspirer Social Ads, a plugin in the Claude marketplace made by Adspirer, is built for this. It lets a user run Meta Ads, which covers Facebook and Instagram, and TikTok Ads from Claude. The connection goes through Adspirer's hosted Social Ads MCP server; MCP (Model Context Protocol) is how Claude reaches outside tools, and "hosted" means Adspirer provides the server.

Priya adds the plugin with the "Add to Claude" button on its marketplace page. She then runs its `/setup` command to connect her Meta and TikTok ad accounts to Adspirer and choose which ones to work on.